Teams that would rather not keep a static API key in GitHub can avoid creating, storing and rotating an `ANTHROPIC_API_KEY` secret altogether. The workflow's own GitHub Actions OIDC token is traded for an Anthropic access token with a short lifetime, and that token is what grants access to the Claude API. Claude Code Action (`anthropics/claude-code-action`) supports this exchange under the name Workload Identity Federation, abbreviated WIF.